Students using Mei's tutoring app stare at a spinner until a whole message arrives. She would like her interface to receive pieces of a message while it is still being produced.

Her backend uses the Python Agent SDK, where `include_partial_messages` in `ClaudeAgentOptions` does this. The option defaults to `False`. When it is `True`, the SDK includes partial message streaming events, and they are yielded as `StreamEvent` messages in the iterator that she already reads.

```python
import asyncio
from claude_agent_sdk import query, ClaudeAgentOptions


async def main():
    options = ClaudeAgentOptions(include_partial_messages=True)
    async for message in query(prompt="Explain long division", options=options):
        print(message)


asyncio.run(main())
```

Mei's message handler now needs to recognize `StreamEvent` messages and pass them to the display.